An app calling the Zoom Team Chat API on behalf of several users needs a token record for each of them. Each record holds the `access_token`, the `refresh_token`, and an `expires_at` field written as an absolute timestamp. This three-field, per-user layout is the storage advice given in the token management example of the Team Chat skill, part of the partner-built Zoom plugin in the GitHub repository anthropics/knowledge-work-plugins.